`ANTHROPIC_BASE_URL` is a provider base URL, and Claude Code still expands it in a remote MCP server's configuration, unlike credential variables such as `ANTHROPIC_API_KEY`, which read as empty in `url` and `headers`. A server entry can therefore use:

```json
"url": "${ANTHROPIC_BASE_URL}/mcp"
```

One exception applies. If the value of the base URL itself embeds a credential, such as a username and password, the reference no longer expands.